Wanting setup to be effortless, Femi adds a shared API token and the hostname of his internal database to the description file of his remote MCP server. He figures that clients reading the file could then connect with no extra steps.

Both values have to come out. The file is an MCP Server Card, a read-only metadata document that describes a remote Model Context Protocol server over HTTP, and cards are public by design. SEP-2127 (created 2026-01-21, now Final) says servers MUST NOT include credentials, internal network topology, proprietary logic, or user/session-specific data in a card. The token is a credential, and the database hostname reveals internal topology.

Femi's card should keep to identity fields such as `name`, `version` and `description`, along with the remote transport endpoints and supported protocol versions.